**I tested prompt caching on Bedrock with a quick "Hi there!" and a cache point. Nothing was cached. Why?**

Your test prompt was too short. Claude Academy's Claude with Amazon Bedrock course states that content must be at least 1024 tokens long to be cached. One "Hi there!" falls well below that, so Claude stores nothing even though the cache point, the `cachePoint` part marking what to cache, is present.

The 1024 tokens are counted as the sum of all messages and parts before the cache point, so no single message has to reach the minimum by itself. For a simple test, repeat "Hi there!" about 500 times ahead of the cache point. That exceeds 1024 tokens and qualifies for caching.